**I keep seeing "a hook changed this call's input after auto mode reviewed it" in Claude Code. I assume my hook is broken and I need to rewrite it?**

Usually not. That denial appears in Claude Code's auto mode when a `PreToolUse` hook returns `updatedInput` with no `permissionDecision` and the server-side classifier hasn't reviewed the altered input. Once the call is denied with this text, Claude is able to issue the changed call a second time, which gives the server the chance to review it.

Your hook can therefore stay exactly as written. The exception is when Claude tells you in its reply that auto mode couldn't check the call; that is the case in which leaving the hook alone no longer applies.